SigV4 signing needs a service name, and a developer inspecting a signed call to Claude Platform on AWS may want to know which value to expect. The same developer may be checking where the request is headed. One string covers both questions. It is the first label of the regional host in `https://aws-external-anthropic.{region}.api.aws/v1/...`, and it is also the signing service name: `aws-external-anthropic`. Claude Platform on AWS is run by Anthropic and is separate from Amazon Bedrock.